# How a Managed Agent Sees Its Memory

In Claude Managed Agents, a session cannot by default see what the agent learned in earlier sessions. Memory stores, a public beta feature, close that gap. A store is a collection of small text documents that outlives any one session, and the agent experiences it as a directory of files.

Every store attached to a session appears in the session container at `/mnt/memory/<store-name>/`. On cloud sandboxes this directory is a FUSE mount. The platform adds no special tools for remembering or recalling. The agent works with the standard file tools it uses elsewhere: `bash`, `read`, `write`, `edit`, `glob` and `grep`. Finding an old note is a `grep` or `glob` call, and recording a new one is a `write` call.

The agent learns about the directory from its system prompt. For each mount, the platform automatically inserts a brief description containing the store's name, its path, its access level and any `instructions` given at attachment. A developer therefore does not need to announce the store in a prompt. The `instructions` value is optional guidance for one store in one session. It supplements the store's own `name` and `description`, and it can hold up to 4,096 characters.

Changes flow back as well. A file that the agent writes under the mount is saved to the store, and the write produces a memory version, an immutable snapshot with a `memver_...` ID. An application that edits a memory from the host with `memories.update` produces versions in the same way, so the audit trail covers changes from both the agent and the application.